Kofi, a web developer, was tidying the charter file for his Model Context Protocol (MCP) interest group. Out of habit he rewrote the template's hint notes as HTML comments, and the build failed. He switched them back to the `{/* */}` style but wrapped a long one over three lines, and it came out mangled after formatting.

Both symptoms are known hazards of the MCP group charter template, whose files are in MDX format (`.mdx`). HTML comments break the MDX build, and `npm run format` corrupts a `{/* */}` comment that spans lines.

There are two safe ways to treat the template's `{/* */}` guidance comments: delete them, or leave them exactly as written. Kofi can remove them all now that his text is in place, or restore them unchanged from `.github/CHARTER_TEMPLATE.mdx` in the `modelcontextprotocol/modelcontextprotocol` repository.